`Auth::token_provider()` in Rust is one of several spellings of the token provider option in the SDK client for Claude Models on Google Cloud (Anthropic managed). The option supplies a function or token source that returns an access token, and it's set when you create the client. The base name is `token_provider`, with these variants:

| SDK | Name |
| --- | --- |
| TypeScript | `bearerTokenProvider` |
| C# | `GoogleCloudClientOptions.TokenProvider` |
| Go | `TokenSource` |
| Java | `.bearerTokenSupplier()` |
| PHP | `tokenProvider` |
| Rust | `Auth::token_provider()` |